**Is there a way to run Enterprise Frontier Safeguards without Access Transparency? I figured leaving the Compliance API off would do it.**

It won't. On Claude Platform on AWS, turning on Enterprise Frontier Safeguards (EFS, in beta) for a workspace also turns on Access Transparency, which records Anthropic personnel access to the data it covers, unless the workspace already has it. Access Transparency depends on the Compliance API. With the Compliance API off, Access Transparency can't turn on, so Anthropic refuses the save and the workspace doesn't get EFS.

The chain is EFS, then Access Transparency, then the Compliance API, and each link needs the next. Know before you save that the change is one-way: nobody on your team can turn Access Transparency off once it's on.